To find the key step of a proof, a solver can relax a single hypothesis and locate exactly where the claim breaks, since that is often where the hypothesis carries the load. To find a route to the conclusion, a solver can begin at the conclusion and keep asking what would imply it until a directly provable statement appears, giving a reversed proof. The solver heuristics in the math-olympiad plugin of Anthropic's claude-plugins-official repository call these two moves "drop a condition" and "work backwards".